Priya is the only in-house lawyer at a logistics company, and three vendor agreements and a policy draft landed in her inbox on the same morning. Most of the language is routine, but each page still needs a careful read before she reaches the few points that call for her judgment.

Claude can take that first read. Given her team's playbook, meaning its standard negotiating positions, and the document itself, whether an NDA, a vendor agreement, or a policy draft, Claude reviews the draft against those positions. It can quote the wording behind every finding and say so when it finds nothing on a point.

The decision remains Priya's as the lawyer. If a vendor clause raises an issue that her playbook doesn't address, she sets the position herself.